**website-seo-audit**

website-seo-audit is an item included in the Website SEO Audit plugin, which Pagespool makes for the Claude marketplace. It produces an SEO (search engine optimization) audit of a website, along with new titles and meta descriptions to paste in. Its description says to use it when somebody asks what is wrong with their site's SEO, why the site doesn't show up or rank on Google, or how to improve it.